**Trying a skill locally with no upload**

Claude Code users can try a custom skill, a folder containing a `SKILL.md` file of instructions, before uploading it anywhere. Claude Code picks up skills from several places, including plugins and a project's own `.claude/skills/` folder. For a quick trial that works in any project, place a copy of the skill folder under your home directory, confirm that the file is at `~/.claude/skills/my-skill/SKILL.md`, and start `claude`. The folder to copy into is `~/.claude/skills/`.